A product manager is weeks from launching a support assistant and wonders how another company tightened its prompts before going live. Anthropic's case study describes what Coinbase, the cryptocurrency exchange, did before releasing its conversational AI system. Coinbase held several collaborative sessions with the Anthropic team, guided Anthropic through its system architecture, and shared the prompts used in its AI chain. Anthropic responded with feedback, best practices, and tips for optimizing Claude prompts, and Coinbase incorporated that feedback into its implementation. The exchange of prompts ran both ways: Anthropic also shared examples of its own complex internal prompts, which inspired Coinbase to structure its instructions to Claude more effectively.